**Doesn't using Claude Code on production code mean AI changes slip in without anyone reading them?**

No change should land unread, and the Claude Code champion kit agrees with you on that. The safeguard is plan mode together with your normal diff review. In plan mode, which you reach by pressing Shift+Tab until it cycles there, Claude proposes exactly what it intends to change and modifies nothing until you approve. Combine that with reviewing the diff, and nothing is applied that you have not inspected. That is the same standard you hold any pull request to. The evidence the kit suggests is a demonstration of plan mode on a real file.